On dependencies, the `CLAUDE.md` of `anthropic-sdk-typescript` tells contributors to avoid adding a new runtime dependency unless it is absolutely necessary. An optional integration must not bring in its dependency for users who don't use that integration. Where an optional dependency can be absent at runtime, the code that requires it fails with an error that names the package to install.